**I'm bumping into rate limits on the Claude API, and my users hate slow replies after they come back from a break. Can prompt caching help with either problem?**

It can help with both, and the 1-hour cache duration suits your case. On rate limits, cache hits are not deducted against your rate limit, so using the 1-hour cache is a way to improve your rate limit utilization. On speed, the 1-hour cache is a good choice when latency is important and follow-up prompts might arrive more than 5 minutes later, after the default 5-minute entry would have expired.

Turn it on by setting `"ttl": "1h"` next to `"type": "ephemeral"` in `cache_control`. The longer duration carries an additional cost compared with the 5-minute cache.